**Decision guide: which Zoom usage data answers your billing question**

The minutes-calculation use case in the general skill of the Zoom plugin (`partner-built/zoom-plugin`, anthropics/knowledge-work-plugins) is meant for billing projections, cost management and cost optimization. It covers both Video SDK sessions and Meeting SDK meetings. The questions below point to the relevant part.

**Do you need the basic facts about one Video SDK session?** Request the session by id with a bearer access token:

```javascript
const response = await axios.get(
  `https://api.zoom.us/v2/videosdk/sessions/${sessionId}`,
  {
    headers: { 'Authorization': `Bearer ${accessToken}` }
  }
);
```

The guide's sample takes five fields from the response: `session_name`, `start_time`, `end_time`, `duration` and `participant_count`. It labels `duration` as total session minutes.

**Do you need to follow Video SDK usage while sessions are happening?** Use the guide's real-time webhook method. An Express handler at `POST /webhook` reads `event` and `payload` from the request body, dispatches on `session.started`, `session.ended`, `session.participant_joined` and `session.participant_left`, and sends back status 200.

**Is accuracy the priority?** The guide recommends the Session Quality API and describes it as the most accurate method, because it draws on Zoom's built-in analytics.

**Are you estimating Meeting SDK costs?** The guide's billing table uses host minutes for that SDK. They depend on how long the meeting lasts, and the number of participants does not enter the calculation.